A warning that shows up once in the logs of a Python v2 or TypeScript v1 Claude API client can mean that the environment defines both a key and a token while the code passes neither. The client does not send both. SDKs for API version `2026-10-21` settle the conflict in favor of the key, so requests authenticate with `ANTHROPIC_API_KEY` and leave out `ANTHROPIC_AUTH_TOKEN`.